**Q: I'm new to support tooling. Zendesk already automates a lot of customer requests with AI, so what gap were its Claude-powered custom agents meant to fill?**

They target the work that happens between a customer's first message and the final outcome. Anthropic's Zendesk case study gives three examples: exceptions to a return policy, complicated warranty claims and detailed billing questions. Smaller companies had handled that work with people, one request at a time. Larger companies with AI teams built one-off automations, which took a lot of engineering time and covered only the easiest cases. Abhinay Kathuria, Director of AI/ML at Zendesk, described the situation this way: "There's a lot that happens behind-the-scenes, and a lot of this was being handled manually."